**Writing a refresh job for the ZDR eligibility list. What's the logic?**

*We match our end customers against Anthropic's eligibility list for zero data retention before marking their Claude API user profiles. I'd rather not pull the whole file on every run.*

Compare IDs first. Each change to the list is published as a new version, so your job can work like this:

1. Repeat the first request you make when downloading the list with the API.
2. Compare the ID it returns with the one you already hold.
3. If the ID has changed, download the new file.

Apply the new file to end customers you haven't marked yet. Profiles that already carry a mark need no update, because a new version doesn't change existing marks.